**Switching between two views inside one Claude Code pane**

To let someone press `1` or `2` and see different content in a pane, a Claude Code mod (a plugin with JavaScript hook code) records the open view in a module-level variable such as `tab`. It draws a row of `Button` elements with `plain: true` and puts the open view below, dimming the inactive button through `dimColor`. The result works as tabs.

```javascript
Box({
  flexDirection: 'row',
  columnGap: 3,
  children: [
    Button({ key: 'tab-one', label: 'One', hotkey: '1', plain: true, dimColor: tab !== 'one',
      onPress: () => { tab = 'one'; $.ui.invalidate('ui.render') } }),
    Button({ key: 'tab-two', label: 'Two', hotkey: '2', plain: true, dimColor: tab !== 'two',
      onPress: () => { tab = 'two'; $.ui.invalidate('ui.render') } }),
  ],
})
```